Someone browsing listings in claude.ai, someone in the Claude desktop or mobile apps, and someone in Cowork are all looking at the same set of published entries. That happens because these surfaces draw on one shared directory. When a plugin bundle or MCP connector goes live, it lands in that directory once. For a plugin, being live means the developer portal shows **Published**; the earlier **Approved** status doesn't let people install it yet.